Some projects exist because claude.ai itself created them for one of its own features. When a Claude Enterprise organization's system asks to read or set a cost label on one of these, the answer is a `404` error. A bulk tagging script should therefore expect that status for feature-created projects. The rule comes from the Admin API for project tags, which is in beta for eligible Claude Enterprise organizations and handles the labels used to classify claude.ai usage and cost.